**Unified Claude and the sandboxed shell**

Unified Claude, when it is on in Claude Desktop on 3P, determines where a task started from the home screen runs its commands: they run in the sandboxed shell. That shell is the isolated environment in which commands issued by the agent (the Claude Code engine) during a task execute, for example `curl`, `pip` and `npm`. The proxy behavior of the sandboxed shell therefore applies to those commands.